**Our code lives on a GitHub Enterprise Server instance. GitHub is GitHub, so I can give ultrareview a PR number like everyone else, right?**

Not in this case. PR mode in ultrareview, Claude Code's research-preview cloud review, is what you get by passing a PR number, as in `/code-review ultra 1234`, and it needs a repository on `github.com`. A repository on a GitHub Enterprise Server instance doesn't qualify.

You can still use ultrareview there by reviewing your local branch. Leave off the PR number:

```text
/code-review ultra
```

This reviews the diff between your current branch and the default branch, including uncommitted and staged changes, and Claude Code uploads the bundled repository state to the cloud sandbox.